A developer has a reviewed input set, a validated grading method, a runnable script and a baseline number for a Claude app, all produced through `/claude-api build-eval`. The aim now is to improve on that baseline using the same eval, which is called hill-climbing. The claude-api skill has a separate workflow for that job, started with `/claude-api hillclimb`.